Event planners using a catering-quote agent on Claude Haiku 5.5 often add a remark while supplier lookups are running, such as "make it vegetarian." The developer forwards that remark as a system message right after the lookup's result, and the quote sometimes comes back with meat dishes.

Claude Haiku 5.5 and Claude Sonnet 5.5 are trained to resist prompt injection that arrives through tool results. A system message sitting directly behind a tool result can look like untrusted text to them, and they can ignore it. The planner's words belong in the `user` message that returns the results, as a `text` block after the final `tool_result`:

```
user message:
  tool_result   (first supplier)
  tool_result   (second supplier)
  text          "Make it vegetarian."
```

That placement only appends to the history, so it has no effect on the check that validates replayed thinking blocks.